Commitments made in chat or email can go unrecorded, and a recurring meeting can belong to a project with no active tasks at all. To catch these, Claude checks recent activity against the task file `TASKS.md` and lists possible missing tasks, leaving the user to choose which ones get added. The check is an extra step of the comprehensive mode (`/productivity:update --comprehensive`) of the `update` skill, part of the productivity plugin in Anthropic's anthropics/knowledge-work-plugins repository.